**Gong, Granola and Figma compared as brand sources**

Brand Voice is Tribe AI's plugin for Claude Cowork. Its discover-brand skill searches a company's tools for brand material, and three of those tools hold quite different records.

| Platform | What it holds | What the skill looks for |
|---|---|---|
| Gong | Sales call transcripts | Company-specific value propositions, recurring phrases across successful calls, and calls that discuss competitors |
| Granola | Meeting notes and transcripts | Summarized brand decisions and action items, which the notes often contain |
| Figma | Brand design systems | Writing guidelines, "voice and tone" sections, and brand personality descriptions |

A Gong transcript search goes after spoken language. The skill singles out calls where competitors are discussed because such calls reveal how the company positions itself.

With Granola, described as the AI notepad for meetings, the skill does not choose between formats. Granola captures notes as well as transcripts, and the skill regards both as valuable.

Figma stands apart because its evidence is indirect: visual brand elements inform voice and tone without being speech or sales copy themselves. File searches use the queries "brand design system", "design tokens", "brand kit", "style guide" and "component library". The skill's reasoning is that Figma design systems often include writing guidelines alongside their visual specs. It therefore checks file descriptions and comments for brand context and looks for "voice and tone" sections in the design system documentation. Where a design file describes the brand's personality, that description reveals voice attributes.